**commerce-prompt-caching on deployment-level changes and short prefixes**

The commerce-prompt-caching skill in Anthropic's commerce-builder plugin treats three toggles as redeploys: a config field marked `(prompt)`, a skill, and an extension. Flipping any of them on a running deployment breaks the prompt cache. A prompt variant has a similar rule, since it should be chosen per deployment and choosing it per request breaks hits. The skill also notes a separate case: a prefix shorter than the model's minimum cacheable length writes nothing to cache.